**The length rule for progress updates on three models**

Progress updates (Claude API beta) are notes that Claude writes between tool calls and returns in `thinking` blocks. Three of the supported models sort their notes by length: Claude Opus 5.6, Claude Sonnet 5.6 and Claude Sonnet 5.5. With these, a note counts as a progress update when it runs past a sentence or two. Anything briefer remains an ordinary `text` block, so both block types can hold Claude's commentary.